**The "Zoom AI Services API" reference file**

"Zoom AI Services API" is a reference file that ships with the Zoom plugin, a partner-built Claude plugin for planning, building and debugging Zoom integrations. The plugin is kept in Anthropic's knowledge-work-plugins repository on GitHub, and within the plugin the file's path is `skills/rest-api/references/ai-services.md`. It describes itself as the authoritative endpoint inventory for AI Services / Scribe, and it mirrors the official Zoom API Hub OpenAPI document for that product area.